**What concrete numbers would we collect for adoption, efficiency and quality in a life sciences AI pilot?**

Anthropic's "Enterprise AI Transformation Guide for Life Sciences" gives examples for each. Adoption metrics track how many people use the tools and how often, including daily active users, feature use and session frequency across teams. Efficiency measures document time saved and productivity gains, such as cutting report preparation from weeks to hours. Quality metrics confirm that outputs meet your standards, using measures like accuracy in data extraction, error rates and first-pass approval rates. These are three of the guide's five dimensions, alongside satisfaction and scientific and regulatory impact.